**How does Claude Fable 5.2's writing stack up against Fable 5.1 and Opus 5.5?**

Early testers preferred Claude Fable 5.2's writing to Claude Fable 5.1's, and they judged its clarity to be similar to that of Claude Opus 5.5.

One situation still deserves attention in your prompt. After long agentic work, whoever reads Claude Fable 5.2's final report typically has not seen the tool calls or files that went into it, so the report has to be understandable by itself. If you ask for final reports or handoffs, add system prompt text telling the model to write self-contained messages for an intelligent but low-context reader.